Firmware engineers at an e-bike maker want quick feedback the moment they open a change, and they also want a deeper look before each release. They assumed a quick automated check would be too sloppy to trust, so they run only one slow review.

Claude Opus 5 supports doing both. Its code review has high recall and high precision: it finds real bugs at a high rate per pass, and its additional findings are mostly real issues rather than false positives. That accuracy holds at lower settings of effort, the parameter that controls how much the model thinks.

So the team runs a fast pass at lower effort at review time, then a more thorough pass later. In either one, they avoid prompt wording such as "be conservative," because Claude Opus 5 might take it literally and report less. Asking for everything and filtering separately works better.